**A retry succeeds, then the next request fails again**

This pattern appears when a harness drops refused thinking for one retry only and then reloads the original history. Claude Sonnet 5.5, like other models with preserved thinking, has its thinking blocks checked against the conversation, and a stale block fails each time it is replayed. The removal therefore has to be saved. As for scope, cut from the block that the Claude API rejected with a 400 through the end, or cut all thinking if `role: "system"` messages or consecutive same-role messages are present. The procedure is known as strip-and-retry.